A nonprofit's volunteer coordinator fixes a typo in the shift sign-up form that her MCP server renders in chat. She saves the HTML, closes the Desktop window, opens it again and calls the tool. The typo is still there.

Desktop caches UI resources, which for an MCP app widget means the HTML that the host fetches for a tool's `_meta.ui.resourceUri`. The `apps-sdk-messages.md` reference in the `build-mcp-app` skill (mcp-server-dev plugin, anthropics/claude-plugins-official) lists "Edited HTML doesn't appear in Desktop" as a known symptom of that cache. Closing the window is not enough. She needs to fully quit the app with ⌘Q and relaunch it, then call the tool again to see the edited form.